# Two engineers discuss a release-notes agent

Priya and Tom maintain an agent on Claude Managed Agents, the beta that uses the header `managed-agents-2026-04-01`. The session has async tools. A custom tool looks up a library and returns the URL of its changelog, which the agent is meant to read with web fetch.

**Tom:** The changelog link is right there in our tool's result. That makes it part of the session, doesn't it?

**Priya:** Not reliably. With async tools, a URL that arrives in a custom tool's result might not count, for web fetch, as a URL that appeared in the session. We can't build on the result alone.

**Tom:** The agent has to read that page. What do we do?

**Priya:** Our backend puts the URL in a `user.message`.

**Tom:** So I forward whatever the tool returned.

**Priya:** There's a step before that. We first check that the URL is one we expect, and only then send it. For us, I'd compare it with the project sites we track and drop anything else.

**Tom:** Fine. Second puzzle. I opened the OpenTelemetry trace for yesterday's test, which was a single turn, and I see three turn spans. Is something duplicating them?

**Priya:** Did the turn go idle at `requires_action`?

**Tom:** Twice.

**Priya:** Then three is what I'd expect. A turn span covers one period of `running`, not a whole turn. Yours ran, went idle, ran, went idle and ran again. That's three periods.

**Tom:** So my report shouldn't label the span count as "turns".

**Priya:** Right. A turn that goes idle at `requires_action` gets more than one turn span, so that label would overstate the number.